A reminder queued in the owner's drafts folder arrives where the owner already works and preserves the thread history, which makes it an improvement on handing back text. Gmail or Microsoft 365 is therefore the route for anything without a route of its own, and paste-ready copy is the fallback when no mail connector exists. PayPal-originated invoices are sent directly through PayPal, and Stripe invoices go by Stripe's own reminder, each only after approval. This routing is laid out in invoice-chase, a skill in Anthropic's Small Business plugin.